Once a rider docks a bike, a bike-share support bot on `claude-sonnet-5-6` should lose its unlock tool, gain a damage-report tool and receive a short note about the change. The developer assumes this takes three separate messages.

One is enough. In the Messages API's mid-conversation tool changes (beta, with a header such as `inline-tools-2026-09-15`), the `content` array of a `role: "system"` message accepts `tool_addition` and `tool_removal` blocks alone or together with `text` blocks:

```json
{
  "role": "system",
  "content": [
    {"type": "text", "text": "The ride has ended."},
    {"type": "tool_removal", "tool": {"type": "tool_reference", "name": "unlock_bike"}},
    {"type": "tool_addition", "tool": {"type": "tool_reference", "name": "report_damage"}}
  ]
}
```

Both tools are declared in `tools`, with `report_damage` marked `defer_loading: true`. A block's `tool` field is a reference of type `tool_reference`, `mcp_tool_reference` or `mcp_toolset_reference`, except when the message defines the tool itself.